Freeing people to concentrate on real decisions is the payoff of building a careful summarization workflow around Claude. Lengthy material such as legal documents takes time to read, and a system that condenses it quickly and efficiently returns that time to the reader. The Claude Cookbook guide "Summarization with Claude", dated August 2024, makes this case for a methodical approach, citing the speed and efficiency it demonstrates; its recorded evaluation used Claude 3.5 Sonnet and Claude 3 Haiku.